An internet provider provisions everything from shell scripts and wants its ticket-triage agent to call an MCP server as itself, with no secret stored. On Claude Managed Agents that means workload authorization grants (WAG), a by-request beta on the Claude API, and the script can add the `wag` credential over plain HTTP by POSTing to the vault's `credentials` path:

```bash
curl --fail-with-body -sS \
  https://api.anthropic.com/v1/vaults/vlt_011CZkZDLs7fYzm1hXNPeRjv/credentials \
  -H "Authorization: Bearer $(ant auth print-credentials --access-token)" \
  -H "anthropic-version: 2026-10-21" \
  -H "anthropic-beta: managed-agents-2026-04-01" \
  -H "content-type: application/json" \
  -d '{
    "display_name": "Tickets",
    "auth": {
      "type": "wag",
      "mcp_server_url": "https://mcp.example.com/mcp",
      "scope": "tickets:read"
    }
  }'
```

The developer swaps in her own vault ID, server URL, and scopes, and removes `scope` if none are needed. The bearer token here comes from CLI sign-in with `ant`. Workload Identity Federation and a Developer API key are the other supported credentials, while Admin API keys aren't supported.